campaign-angle-finder is a skill in the Enginy plugin on the Claude marketplace that compares three ways to approach the same buyer. Each of these approaches is a campaign angle. For every angle, the listing says the skill supplies three things: a distinct opening line, a pain point and a reason to reach out.